The `cease-desist` skill, part of the ip-legal plugin in Anthropic's claude-for-legal GitHub repository, loads its context from the practice profile at `~/.claude/plugins/config/claude-for-legal/ip-legal/CLAUDE.md`. It reads four parts of that file. `## Enforcement posture` supplies the posture, cease-and-desist (C&D) triggers, soft-letter criteria, approval matrix and automatic escalations. `## IP practice profile` supplies the practice area mix, registered jurisdictions and outside counsel roster. `## Outputs` gives the work-product header and role, and `## Who's using this` records whether the user is a lawyer or a non-lawyer.